`async_tools` is a parameter on Claude Managed Agents scheduled deployments (beta), and it should be set on new deployments. The value `{"type": "enabled"}` gives the session created by each run async tools. Async tools change how a client answers calls. In the Python SDK's `client.beta.deployments.create` call, the argument is:

```python
async_tools={"type": "enabled"},
```